How easily a business owner can get to the person who decides on a purchase is rated along six steps. Finding no contact route gives 1, having only a general company contact gives 3, and knowing a named person without decision authority gives 4. Naming the decision-maker lifts the rating to 6 when the contact is inferred but unverified, or to 8 with a verified direct contact. The maximum, 10, requires a shared customer or mutual connection willing to introduce. Anthropic's Small Business plugin calls this scale reachability in its lead-finder skill, where it is 20% of the lead score.